**Briefing: what is generated and what is hand-written in anthropic-sdk-rust**

The GitHub repository anthropics/anthropic-sdk-rust holds Anthropic's Rust client library for the Claude API. Programs import it as `anthropic`. The crate combines generated code with hand-written code, and its contributor file, CLAUDE.md, is divided the same way. A generator writes all of CLAUDE.md except the part headed "This repository's own rules", which holds the rules for hand-written code. A change anywhere else in the file belongs in the generator.

These parts of the repository are hand-written:

- `src/helpers/`
- `src/platforms/`
- `src/credentials/`, except for `cache`
- the `custom` modules of `src/dispatch`, `src/error` and `src/telemetry`
- `src/lib.md`, `examples/` and `README.md`

A helper extends a generated type from the helper's own file, adding methods in an `impl` block.

Finding code is mostly direct, because a file's path is its module's path. The exception is the stream types in `src/helpers/messages` and their beta aliases in `src/helpers/streams.rs`, which are public in `streaming`. Helpers for what is in beta sit under `helpers::beta`, and a beta helper that has a stable twin takes the twin's name with `Beta`, as `BetaMessageStream` does. Code that several helpers share is kept in `src/helpers/internal/`.

Each cloud platform is a module under `platforms`, has its own `Client`, and sits behind a cargo feature. A maintainer lists the methods that a platform supports in the generator's config. Features are additive, and the docs show which feature each item needs.